**Admin access needed** appears in Anthropic's Verification Portal when a person who is neither an admin nor an owner of the organization opens an enrollment link. That person can't link the user profile. One way forward is switching to an organization where they do hold one of those roles. Failing that, your platform should tell the end customer that an admin or owner of their Anthropic organization has to open the link.